**Why a hand-tuned output schema can differ after upgrading the Anthropic Ruby SDK**

If a Ruby model class has `type:` or `all_of:` written by hand in a field's options, or uses a field type that you defined yourself, the output schema sent to the API can differ once you reach Anthropic Ruby SDK 2.21.0. Earlier versions ran a second pass that could change such a schema again. The 2026-12-14 release conformed the output schema a single time and sent that result. Classes with neither a hand-written structural keyword nor a custom field type were not affected by the removal of the second pass.